**Admin API rate limit and project tags**

The Admin API rate limit of an organization applies to the project tag endpoints, which are a beta part of the Claude Admin API. Requests to them count toward that limit. Each request names one project or adds one value, so a bulk job's request count grows with the number of projects and values involved. A plan for such a job should allow for the limit.